**`/cd` and plugins in Claude Code**

`/cd` moves a Claude Code session to another directory. On v2.1.246 or later, the move also applies the plugins that the new directory's settings enable, except for plugins that need an install. This differs from `/reload-plugins`, which shows a warning and pauses when a reload would trigger a full re-read of the conversation instead of a read from the prompt cache. With `/cd`, the plugin change belongs to the move and that warning doesn't appear.